Coming back to a laptop after a month away, a developer may not remember what the second sign-in for the `ant` CLI (Claude Platform) was called or how it was configured. The CLI keeps each sign-in under a named profile, so the answer takes two looks: one across all profiles and one into the profile of interest. `ant profile list` gives the overview, and `ant profile get --profile other-ws` reads the profile named `other-ws`.